**Q: I've built lots of small single-purpose tools on the theory that narrow tools are easier for Claude to choose between. Several return facts about the same record. Should I just polish their descriptions?**

Polishing won't get far. With the Claude Messages API, a good description can't help much when several tools do nearly the same job, because Claude has to guess which ones a question needs. Combine the overlapping tools into one, with a parameter that says what to return.

In a Claude Academy demo on Claude Sonnet 5 (September 2026), four of six thin tools each returned one project fact. They became a single tool, `lookup_project_status`, with a `fields` parameter for choosing facts. The permit and billing tools did different jobs, so they stayed separate, and six tools became three.